A finance student practicing report writing types "Create a coverage initiation report for Tesla" and expects pages of analysis. A menu and a question come back instead.

This is the response prescribed by the initiating-coverage skill, the five-task equity research workflow in Anthropic's anthropics/financial-services repository. The skill runs only one task per request, so when someone asks for a whole initiation report, it tells Claude not to start any task and never to assume which one comes first. Claude is to list the tasks and ask:

```
1. Company Research - Research business, management, industry
2. Financial Modeling - Build projection model
3. Valuation Analysis - DCF and comparable companies
4. Chart Generation - Create 25-35 charts
5. Report Assembly - Compile final report

Which task would you like to start with?
```

Similar wording, such as "Write an initiation report for [Company]", gets the same treatment. The student moves forward by choosing a task.